Respond mode, run as `/ip-legal:takedown --respond`, is the part of the takedown skill in Anthropic's claude-for-legal ip-legal plugin that triages a DMCA §512(c)(3) takedown notice the user has received. It proceeds in four steps. Claude reads the incoming notice, assesses it, presents four options with their tradeoffs, and writes a triage memo. The options are to comply, send a counter-notice, engage the sender, or ignore, and the skill calls for recommending one of them with two sentences of rationale.